**Vault secrets in Claude Managed Agents**

A vault secret in Claude Managed Agents (beta) stays outside the sandbox where `bash` and file tools run. An MCP credential never enters the sandbox, and it is limited to the MCP server URL it is for. With an environment variable credential, code in the sandbox sees a placeholder. That kind of credential is limited by three things: the hosts the credential allows, its injection location, and the environment's allowed hosts.